Claude Code's `/init` command generates a starter CLAUDE.md context file, and Anthropic's November 2025 guide suggests four steps to consider afterward. Review the generated content for accuracy. Add workflow instructions Claude couldn't infer, such as branch naming conventions, deployment processes and code review requirements. Remove generic guidance that doesn't apply to the project. Commit the file to version control so the team benefits.